# Troubleshooting Custom Skill Updates for Claude (Anthropic Python SDK)

These entries apply to the Claude Cookbook custom skills notebook, which manages custom skills (uploaded file packages that give Claude specialized knowledge) through the Skills API. That API is generally available in SDK 2.x, where `client.skills` requires no beta header.

**The Financial Analyzer skill has no healthcare thresholds.**
Open `interpret_ratios.py` and look for a `'healthcare'` key in the `BENCHMARKS` dictionary. It should define `current_ratio`, `debt_to_equity`, `roe` and `gross_margin` with excellent, good, acceptable and poor levels, plus `pe_ratio` with undervalued, fair, growth and expensive levels. Once the entry is saved locally, upload it as a new version:

```python
from anthropic.lib import files_from_dir

version = client.skills.versions.create(skill_id=skill_id, files=files_from_dir(skill_path))
```

`skill_id` must identify the skill that was already uploaded, and `skill_path` is the skill's local directory.

**No exception appeared, but there is no version ID.**
The notebook's helper `create_skill_version(client, skill_id, skill_path)` wraps the call above in try/except, so a failure arrives as a return value. Success yields `{"success": True, "version_id": version.id, "created_at": version.created_at}`, and failure yields `{"success": False, "error": str(e)}`. Read the flag first:

```python
result = create_skill_version(client, skill_id, skill_path)
if result["success"]:
    print(result["version_id"], result["created_at"])
else:
    print(result["error"])
```

**Cleanup ran, but the skills are still in the workspace.**
This is the default behavior of the notebook's `review_and_cleanup_skills(client, dry_run=True)` helper, which only reports what it would delete. To remove the skills that the notebook created, turn the dry run off:

```python
review_and_cleanup_skills(client, dry_run=False)
```

That deletion is permanent, so read the dry-run list before running it.